### Who at the customer's company should click my link?

**Asked chattily:** Hey all! I'm drafting the onboarding email for our linked billing flow (Claude Platform OAuth, beta). I was going to write "any teammate can approve this." Sound okay?

**Answer:** That line would send people into a dead end. Approving linked billing for a Claude organization takes the Admin or Billing role in that organization. A person who holds neither role in any organization sees an approval page with no organization to offer. If they click the button that returns to your app, your redirect URI receives `error=access_denied` along with your `state` value, and no connection is made. Address the email to someone with the Admin or Billing role instead.